**Q: I just created my first project in Claude Cowork. Which parts am I responsible for filling in?**

A Claude Cowork project, which is a workspace for one stream of work, has four parts. Three of them are yours to set up:

- **Instructions**, a brief scoped to this project alone.
- **Scheduled tasks**, recurring runs that belong to the project.
- **Context**, one or more folders or links that Claude should work from.

The fourth part is **memory**, and Claude builds that one for you from the conversations you have inside the project. You don't write it. If you start a project from scratch, it begins empty, and you can add instructions and context as you go.